The partial-credit and penalty check examines the scoring scheme of an eval built on Claude Platform. It asks whether a degenerate policy, meaning a strategy that scores well without solving the task, has become the best option. The typical failure arises when the penalties for attempting a task and stumbling are larger than the reward for succeeding. Under such a scheme "do nothing" wins, so the credits and penalties must be set to avoid that outcome.